**Connecting a university's Canvas to Claude for Education**

A university that runs its courses in Instructure's Canvas and wants to link that system to its Claude for Education plan does so through an LTI 1.3 app. The intended people for the job are administrators of Claude for Education and administrators of the Learning Management System (LMS), which here means Canvas. The integration they enable is called the Claude LTI.